Not everyone wants to pipe an install script into a shell to get the Anthropic CLI (`ant`). On a machine with Go 1.26.11 or later, this command installs it from source:

```sh
go install github.com/anthropics/anthropic-cli/v2/cmd/ant@latest
```

Mac users who manage their tools with Homebrew have a second alternative, which is to run `brew install anthropics/tap/ant`.